The beneficiary of a family trust discovers that the trustee steered trust money into the trustee's own business. Her attorney needs a checklist of what to establish. The claim-chart skill in Anthropic's litigation-legal plugin has a template for breach of fiduciary duty with four baseline elements. The first is the existence of a fiduciary relationship. The second is breach of a fiduciary duty, which may be the duty of care, the duty of loyalty, or the duty of good faith. The third is causation. The fourth is damages or, in equity, unjust enrichment / disgorgement.

That last alternative means the chart can address what the trustee gained as well as what the beneficiary lost. All four elements remain subject to the controlling jurisdiction's pattern jury instruction or governing statute, which should be confirmed before evidence is mapped.